Code Mode, the experimental Claude Code option in which Claude writes JavaScript to call tools, has specific availability conditions. As announced on November 12, 2026, it works in interactive terminal sessions with a Claude subscription or Claude Console account, on Claude Opus 5.5, Claude Sonnet 5.5, Claude Haiku 5.5, or Claude Fable 5.2. It isn't available through gateways, or for organizations that use the HIPAA configuration or zero data retention. A December 10 update added access through cloud providers on version 2.1.331 or later, and the Code Mode docs list other requirements.